Anthropic's mcp-builder skill, a guide in the anthropics/skills GitHub repository for creating MCP (Model Context Protocol) servers, sets one standard for quality in its overview: "The quality of an MCP server is measured by how well it enables LLMs to accomplish real-world tasks." An MCP server, in the skill's terms, lets LLMs interact with external services through well-designed tools, and it is judged by what those LLMs can then get done.